**A pattern of identical holes is one feature row, not one row per hole, right? And what's mandatory on that row? Asking about the claude-for-manufacturing geometry estimate.**

Right. The Features block has one row per feature or patterned feature set, so a hole pattern takes a single row with its `count`. Six fields are required: `type` (face, pocket, through-bore, hole pattern, fillet, chamfer, slot, thread), `count`, `dimension` (with units, as read), `tolerance_driver` (whether the tolerance decides the process), `reading_basis` (how the callout was read) and `source_ref`. The `source_ref` gives the view and zone, or the note number. The geometry estimate contract does not permit a feature with no `source_ref`.